`include_default=true` is the parameter to set when you list workspaces to check a customer-managed encryption key on Claude Platform. From the results, pick the workspaces whose `external_key_id` holds the key's ID, which starts with `ekey_`. Finally, send a Messages API request in each of those workspaces, using an API key that can act in that workspace. This is the per-workspace check that follows a successful validation after an `external_key` event from organization webhooks (beta).